**Q: Is rewriting the `tools` array really the only way to change what Claude can call in a long session? I assumed broken thinking blocks were the unavoidable price.**

It isn't the only way. Preserved thinking on the Claude API checks that the conversation before a replayed thinking block is unchanged, and the beta `inline-tools-2026-09-15` (tool changes by value) lets you change tools without touching that prefix. Send `tools` on every request exactly as it was on the first one. Whenever you later add a tool, redefine one or withdraw one, append a single `role: "system"` message that carries the change. Since the history only grows at the end and nothing already sent moves, the earlier thinking blocks continue to verify.